Anry, a Claude marketplace plugin made by Flowganise Pty Ltd, reads sessions recorded on the user's own site. The recording is done by a tag that the user installs, and the user discloses that tag to the site's visitors. Anry's listing states two limits on what is captured: form inputs are masked inside the browser, and a browser sending Global Privacy Control is not recorded.